# Design note: what to store after a customer links

Linked billing, a feature of the Claude Platform OAuth beta, connects a customer's Claude organization to one of your user profiles so that the customer can pay for Claude API requests. The code exchange that follows the customer's approval returns up to three values, and they belong in two kinds of storage.

| Value | Storage | Purpose |
| --- | --- | --- |
| `connection_id` | The customer's record | Ending the connection from your back end later |
| `access_token` | Secret storage | Billing this one customer, for up to 1 hour |
| `refresh_token` | Secret storage | Getting new access tokens; present only if you asked for `offline_access` |

**Two different tokens.** The `access_token` belongs to the customer. It is distinct from the token of your operator service account, the identity under which your back end sends requests. Its reach is narrow: it can't bill any other customer.

**Why keep tokens that the main path doesn't use?** When you bill as your service account, each request names the customer through a user profile ID in the `anthropic-user-profile-id` header, which also counts the request in that profile's usage. The OAuth tokens play no part in that. They become necessary when you use a separate credential for each customer.

**One chance to write.** The exchange hands over the OAuth tokens once, so persist them as soon as the response arrives. If a refresh token is lost, recovery means unlinking the customer and asking them to link again.

**A field to leave out of the schema.** The response doesn't tell you which organization the customer linked, so the exchange can't fill in such a column.